A solar-panel installer keeps a small quoting tool alive with an agent that makes code changes. The sole developer wants one model with its settings untouched and no second model involved, and is choosing between Claude Sonnet 5.5 and Claude Opus 5.5.

Anthropic's internal agentic-coding benchmark, 370 repository tasks graded by their own tests, covers this pair. Claude Sonnet 5.5 at its default effort (`high`) scored 77.8% for $0.33 USD per attempt. Claude Opus 5.5 at its default effort (`medium`) scored 86.6% for $0.84 USD. Effort is the setting that trades cost for intelligence, and neither run had an advisor, a second model consulted during the task.

Picking Claude Sonnet 5.5 gave up about 9 points for about two fifths of the cost. The Claude Opus 5.5 figure used five attempts per task and the Claude Sonnet 5.5 figure used one.